**Turning `bash` or `edit` on or off for one agent**

Whether Claude has the `bash` tool or the `edit` tool in a Managed Agents agent can be decided tool by tool, regardless of the toolset-wide `default_config`. A true or false value on the tool's own block takes precedence over that default. In Anthropic's Terraform provider this optional switch is `enabled`, found on each of the two blocks within `tools.agent_toolset_20260401.configs` of `anthropic_beta_agent`.

```terraform
tools = [{
  agent_toolset_20260401 = { configs = [{ bash = { enabled = false } }] }
}]
```